Agents in Claude Managed Agents are persistent objects that are created once and then referenced by ID. When a Go program needs to archive one, that stored ID is what identifies it, accompanied by a context and an empty `anthropic.BetaAgentArchiveParams{}` value. The Go SDK's beta method for the job is `client.Beta.Agents.Archive`.

```go
if _, err := client.Beta.Agents.Archive(ctx, agent.ID, anthropic.BetaAgentArchiveParams{}); err != nil {
    panic(err)
}
```